# How to list local sessions for a time window

Local sessions run on users' machines, and the Claude Compliance API lists them at `GET /v1/compliance/apps/sessions/local`. These steps retrieve one date range without a 400 `invalid_request_error`.

**1. Write range filters with dots.** The names are `created_at.gte` or `created_at.gt` for the lower bound and `created_at.lt` or `created_at.lte` for the upper bound. Bracketed range filters such as `updated_at[gte]` belong to the Safety Cases API, which is the exception to the dot convention. Elsewhere, brackets appear as the `[]` suffix of array filters like `activity_types[]`.

**2. Give each timestamp a UTC offset.** Use RFC 3339, for example `2024-03-01T00:00:00Z` or `2024-03-01T00:00:00+00:00`. This endpoint answers an offset-free value with `created_at.gte: Input should have timezone info`.

**3. Put the upper bound after the lower bound.**

```text
GET /v1/compliance/apps/sessions/local?created_at.gte=2024-03-01T00:00:00Z&created_at.lt=2024-04-01T00:00:00Z
```

Swapping those two dates returns `created_at.lt must be strictly after created_at.gte.` The bounds may be equal only for the pair `created_at.gte` and `created_at.lte`. When the order is wrong, send a later upper bound or drop one bound.

**4. Follow the `page` token.** Session endpoints paginate with an opaque `page` parameter, not `after_id` or `before_id`. Copy `next_page` from each response into `page` unchanged. These endpoints return no `has_more` field, so the listing is complete when `next_page` is `null`.

In this Python loop, `get` is a function you supply that sends an authenticated GET request and returns the parsed JSON body:

```python
def list_local_sessions(get):
    params = {
        "created_at.gte": "2024-03-01T00:00:00Z",
        "created_at.lt": "2024-04-01T00:00:00Z",
    }
    while True:
        body = get("/v1/compliance/apps/sessions/local", params)
        yield body
        if body["next_page"] is None:
            return
        params["page"] = body["next_page"]
```